**Proxies between Claude Desktop and Claude Platform on AWS**

An organization's own proxy, placed between Claude Desktop and Claude Platform on AWS, should pass each request through unchanged. In Claude Desktop 19.39161.1 or later, Claude tab sessions in **Manual** mode send requests that ask the inference provider to review Claude's shell commands and sub-agents. If the proxy refuses those requests, turns in the Claude tab can fail.